The HIPAA Implementation Guide is Anthropic's full guide to HIPAA, covering Claude Enterprise and configuration requirements. It is published in the Anthropic Trust Center at https://trust.anthropic.com/resources. The Claude API's data retention documentation addresses HIPAA readiness, the arrangement for handling protected health information (PHI), for the Claude API, and it sends readers to this guide for Claude Enterprise and for configuration details.